**What comes back when an external key is retrieved**

A successful request to `GET /v1/organizations/external_keys/{external_key_id}` in the Claude API yields one record: the CMEK external key config with the requested ID, owned by the organization that made the call. Such a config is the thing that workspaces attach to, and existing encrypted data depends on it for decryption. The beta Get External Key endpoint names this return type `BetaExternalKey`.